**Q: I've piped into CLIs for twenty years. Why does `python3 gen.py | ant beta:agents create` ignore my input? Tools normally block until stdin arrives.**

`ant`, Anthropic's CLI for the Claude API, doesn't block that way. It looks at stdin a single time and waits 10 ms at most. If nothing has shown up by then, it never reads stdin for that run. A generator script that takes longer than that to emit output loses the race, and its body is ignored.

Both of these shapes have the problem, because each depends on a running command:

```sh
cmd | ant ...
ant ... < <(cmd)
```

Supply a body that is ready at startup instead: a heredoc, `< file`, or a bash or zsh here-string such as `<<<"$body"` filled from output you captured beforehand.